Ivan is wiring up an agent that generates configuration files, and he wants each file checked before the agent moves on. He is unsure how much to tell the checker: the whole conversation, or something smaller?

Something smaller, according to Anthropic's article "Building multi-agent systems: When and how to use them." In its verification subagent pattern, where a dedicated agent tests the main agent's work, the main agent completes a unit of work and, before proceeding, spawns the verifier with three things: the artifact to verify, clear success criteria, and tools to perform verification. The verifier does not need to understand why the artifact was built as it was. It only determines whether the artifact meets the specified criteria.

Ivan passes the finished file, a written list of what a valid file must satisfy, and the tools to test it, and leaves the reasoning history out.